Extra provider usage during browsing, and clicks refused when no verdict came back, followed from a change in Claude Desktop v6.28899.2 on 2026-11-19. In third-party (3P) deployments with Auto mode available, every click and drag was sent to Auto mode's safety check, which the provider ran, and this happened in all permission modes. The feature affected was the built-in browser, whose key is `builtinBrowserEnabled`.